Human feedback is what a self-improving agent learns from, and some of it will be mistaken. To keep an agent from accepting bad input uncritically, it can be supplied with enough context to sanity-check what it is told, and the set of people whose input counts can be filtered. A person should also stay involved at one of two points, filtering or final review. These precautions come from the team at Warp, which builds its agents with skills on the Claude Platform.